# Code Mode reasons about account access and availability

`it isn't open to your account in this version` and `it isn't open to your account yet` are reasons Claude Code gives after `Code Mode (experimental) isn't available`. Code Mode is the feature in which Claude makes tool calls from JavaScript it writes. For either reason, update if your version is older than v2.1.323. On a newer version, check your network connection and start again, and try another day if the reason remains. A related reason, `Anthropic has turned it off for now`, calls for updating Claude Code or starting again later.